`--format auto` is an output option of the `ant` CLI, the command-line tool for the Claude API. On a list command it overrides the interactive explorer, which is what list commands open by default when they run in a terminal. Here it is applied to listing the events of a Claude Managed Agents session:

```bash
ant beta:sessions:events list \
  --session-id session_01JZCh78XvmxJjiXVy3oSi7K \
  --format auto
```